Aircraft mechanics at a charter operator query thick maintenance manuals through an internal assistant that runs on Microsoft Foundry. The developer has two wishes for the move to Claude Opus 4.8: load several manuals into a single request, and get answers generated faster.

The first wish was met at launch. On May 28, 2026, Claude Opus 4.8 (`claude-opus-4-8`) supported a 1M token context window by default on four platforms: the Claude API, Amazon Bedrock, Google Cloud, and Microsoft Foundry. The context window is the amount of text the model can work with in a request.

The second wish depended on the platform. Fast mode, the option for quicker output token generation, was offered for Claude Opus 4.8 as a research preview on the Claude API only. The Foundry deployment got the large window without fast mode.